# Code review: calling a skill from a home-directory plugin (Claude Agent SDK, TypeScript)

A pull request tried to load a plugin named `shared-plugin` and run its `greet` skill. Plugins are local directories that extend a Claude Code session, and skills are one kind of capability they can carry. The submitted call looked like this:

```typescript
query({
  prompt: "/greet",
  options: {
    plugins: [
      { type: "local", path: "./local-plugin" },
      { type: "local", path: "~/.claude/custom-plugins/shared-plugin/skills" }
    ]
  }
});
```

**Comment 1, the tilde.** The Claude Agent SDK leaves `~` unexpanded in a plugin's `path`. Please construct the full location with `os.homedir()` from `node:os` and `path.join()` from `node:path`.

**Comment 2, the trailing `skills` segment.** A plugin's `path` has to name its root directory, meaning the parent of `skills/`, `agents/`, `hooks/`, `commands/`, or `.claude-plugin/`. This one goes a level too deep, so drop the last segment.

**Comment 3, the prompt.** Skills that come from plugins are namespaced with the plugin's name to avoid conflicts. Direct invocation takes the form `/plugin-name:skill-name`, which here is `/shared-plugin:greet`.

The revised version addresses all three comments and keeps the project plugin beside the shared one:

```typescript
import { query } from "@anthropic-ai/claude-agent-sdk";
import * as os from "node:os";
import * as path from "node:path";

for await (const message of query({
  prompt: "/shared-plugin:greet",
  options: {
    plugins: [
      { type: "local", path: "./local-plugin" },
      {
        type: "local",
        path: path.join(os.homedir(), ".claude", "custom-plugins", "shared-plugin")
      }
    ]
  }
})) {
  if (message.type === "assistant") {
    console.log(message.message.content);
  }
}
```

The first entry needed no change, since a relative path such as `./local-plugin` is resolved against the `cwd` option.